**Architecture question: with MCP sampling, does the model integration work go away, or does it land somewhere else?**

It moves. Sampling in the Model Context Protocol (MCP) lets a server ask its connected client to call a language model like Claude, and that transfers the AI integration complexity from the server to the MCP client. The trade makes sense because the client often already has the necessary connections and credentials in place. On the client, you write a sampling callback that receives the server's request, calls Claude and returns the generated text. The server is left with creating a prompt, sending the sampling request and using the result.